**Q: Steps to deploy the Meeting Prep Agent template from anthropics/financial-services as a managed agent?**

Export three environment variables, `ANTHROPIC_API_KEY`, `CRM_MCP_URL` and `CAPIQ_MCP_URL`, and then run the deploy script with the slug `meeting-prep-agent`. The script's relative path assumes you are in the template's directory, `managed-agent-cookbooks/meeting-prep-agent`:

```bash
export ANTHROPIC_API_KEY=sk-ant-...
export CRM_MCP_URL=... CAPIQ_MCP_URL=...
../../scripts/deploy-managed-agent.sh meeting-prep-agent
```

Replace the placeholders with your own key and URLs. The script `deploy-managed-agent.sh` is shared by the managed-agent templates in the anthropics/financial-services repository. It uploads skills, creates the leaf workers and calls `POST /v1/agents` with the resolved config. For the Meeting Prep Agent, the three tiers are `profiler`, `news-reader` and `pack-writer`.